`kpler_get_ais_historical` and `kpler_get_ais_latest` are the two AIS vessel-tracking tools of the Kpler MCP connector, the Claude marketplace plugin that links Claude to Kpler's maritime and commodities intelligence. Like every operation in the connector, both tools are read-only and cannot modify any data in Kpler's systems.